Pacing a nightly batch of invoice checks

Every night at closing time, an accounting product starts one agent session for each unreconciled invoice. Some nights there are 900 invoices, and the developer's script fires all of the requests at once. She wants to know how quickly she may start them.

On Claude Managed Agents (beta, header `managed-agents-2026-04-01`), starting a session is a call to a create endpoint. Create endpoints, which include those for agents, sessions, and environments, are limited to 300 requests per minute for each organization. At that rate, 900 sessions need at least three minutes, so the script should queue the invoices and release no more than 300 in any minute.

If the same job also creates agents or environments, those are create requests too, and the pacing should leave room for them. The organization's spend limits and usage-tier rate limits apply as well.